**`plugin_errors` on `system/init`**

`plugin_errors` is a field of the `SDKSystemMessage` type, which describes the `system/init` message in the Claude Agent SDK for TypeScript. Version 0.3.283 added it to the type. It includes `path` for a `--plugin-dir` entry that did not load, so a host can identify the plugin directory that failed.